"Where is the button to get rid of this thing?" asks an engineer at a fitness-coaching company, who registered a duplicate app by mistake while wiring up customer-paid Claude API usage.

The duplicate is a Linked billing app, a Claude Platform OAuth feature in beta through which customers link their organizations and are billed for requests. She removes it in the Claude Console:

1. Open the app's **Settings** tab and either save or discard any unsaved changes.
2. Find **Danger zone** and click **Delete app**.
3. Confirm by clicking **Delete app** once more.

A second route is the OAuth apps page, where the app's row menu includes **Delete**.

She should check that she has picked the duplicate and not the real app. Deleting can't be reversed, and it unlinks every customer of the app. Anthropic doesn't email those customers, so anyone linked needs to hear from her beforehand.